**An organization's private repositories don't show up**

If the private repositories of one GitHub organization are missing from both the **New project** dialog and **Project settings > Environment** in Claude Code Projects, check whether that organization enforces SAML SSO. Where it does, the repositories remain hidden until you have signed in to the organization through SSO on GitHub and afterward reconnected your GitHub account to Claude. This is the SSO authorization step of GitHub setup for Projects, a feature offered as a public beta to Pro, Max, Ultra, Team, and Enterprise plans.